**Generated session title in Claude Code**

The generated title is a short summary of the first prompt, which Claude Code creates for a session that the user hasn't named. A background request to the small/fast model, normally a Haiku-class model, writes it. The title works as a resume handle, so it can be passed to `claude --resume` or `/resume`. There are two exceptions. A `claude -p` run started directly from a shell or script doesn't get one, and terminal and Agent SDK sessions don't get one when `CLAUDE_CODE_DISABLE_TERMINAL_TITLE` is set to `1`.